**Trade-off question. After server-side fallback breaks my message thread, what do I gain and lose with each way of recreating it?**

Both ways send the full conversation in a new create request on the Claude API (message threads are in beta). Option one leaves `model`, `fallbacks`, and every other parameter as they were, which is what the SDK thread helper does. You stay aimed at your requested model, but the API stores the new thread only if that model answers. Another fallback answer means repeating the full create on the next turn, possibly on every turn under sticky routing. Option two starts the thread on the fallback model itself. The API stores it at once, and the thread remains on that model.